**Q: The Claude Approvals check is pending on my PR. Can PR Steward clear it for me?**

It depends on what the check is waiting for. Claude Approvals is a Claude Ship agent, like PR Steward and Code Review. When its check waits for something that a commit can fix, such as open Code Review findings, PR Steward works on that. When the check waits for people's approvals, PR Steward leaves it alone, and you still need those people. One side effect to plan for: after PR Steward pushes to the GitHub pull request, the Claude Approvals check can ask for approvals again. PR Steward is in public beta on Claude Team and Enterprise plans.